**Making the README suggestion go away**

Mei, a technical writer, was asked to tidy her team's plugin checks. Each run prints a suggestion that one README lacks installation instructions. She pasted the suggested text exactly as shown, and the suggestion came back.

That text is the `Advice` block from Claude Code's `claude plugin validate` (v2.1.295 or later). It appears when a plugin's README has no line installing the plugin from a marketplace. Clearing it normally takes two steps: paste the suggested line into the README that the block names, then run `claude plugin validate` again in the shell.

Mei hit the exception. Her suggested line contained the placeholder `<owner>/<repo>`, and pasting a placeholder unchanged doesn't clear the advice. The line needs the marketplace's real source in that spot, as `acme/tools` does here:

```text
/plugin install deploy-helper --marketplace acme/tools
```